# Troubleshooting: a long Claude chat with thinking keeps losing its messages cache

**Symptom.** A multi-turn app on the Claude Messages API uses thinking and prompt caching. On some turns, much of the conversation is processed again instead of being read from the cache.

**How thinking is cached.** `cache_control` cannot cache a thinking block directly. Thinking blocks from previous assistant turns get cached along with neighboring content, and they count as input tokens when read. Anything that removes them changes the cached prefix.

**Check 1: Did the thinking configuration change?** The mode, plus `budget_tokens` in extended mode, is rendered into the prompt. A new value always invalidates message blocks. It also invalidates tools and system on models that place the configuration before them. Hold it constant across turns.

**Check 2: Does the miss follow a non-tool result?** The outcome depends on the model. Thinking blocks are preserved by default, and the cache holds, on:

- Claude Opus 4.5 and later Opus models
- Claude Sonnet 4.6 and later Sonnet models
- Claude Haiku 5.5
- every Claude Fable and Claude Mythos model

Any other model strips all previously cached thinking blocks from context and removes the messages that follow them from the cache. Tools and system remain valid.

**Check 3: Did the API drop a block?** A thinking block that is not preserved on a request gets dropped, and the prefix changes from that point forward for that request. Only the messages cache is affected. Blocks that the receiving model can read keep the cache intact when you return them unchanged.